PocketSmith Complete Access, the Claude marketplace connector for the PocketSmith personal finance software, lists named tools, the individual operations it makes available to Claude. Those for analysis and forecasting include `cash_flow_forecast`, `financial_health_snapshot`, `find_recurring_expenses`, `forecast_accuracy`, `get_budget` and `get_budget_summary`. Three further tools on the list are `get_account`, `get_attachment` and `get_category`.